A front-end developer using Claude Code in VS Code has two cautious habits. Before stepping back to an earlier point in a conversation, she pastes the later messages into a text file. And she avoids the Up key while writing, after once seeing her draft swapped for an old prompt.

Both habits relate to changes in the VS Code extension's new look, the redesigned panel controlled by `claudeCode.newLook`. In Claude Code 2.1.339 (December 7, 2026), rewinding a session in the new look was changed to continue in the same tab, with the later messages kept in an archived copy. Her text file duplicates what that copy holds.

The same release changed the Up key in the new look to keep your draft instead of replacing it with an earlier prompt. Both changes were made for the new look, so she needs it turned on.